**Q: New to this. Is logging of Anthropic's calls to my CMEK key always on automatically, or is there a step I could miss?**

There can be a step. With customer-managed encryption keys (CMEK), your cloud's audit log can record every operation Anthropic performs with your key, such as wrapping and unwrapping the data keys that encrypt your stored data. On some providers you have to turn that logging on yourself, and where that applies, the CMEK setup instructions list it as a prerequisite. Read the prerequisites for your key management service before assuming that calls are being recorded.

If your key is in AWS KMS, keep in mind when reading AWS CloudTrail that some entries are expected errors.